Microsoft Foundry (hosted on Azure) offers effort, Claude's control over tokens spent per response, on fewer models than any other platform. Its Messages API list holds seven: Claude Opus 5.5, Claude Opus 5, Claude Opus 4.8, Claude Sonnet 5.6, Claude Sonnet 5.5, Claude Sonnet 5 and Claude Haiku 5.5. No Claude Fable or Claude Mythos model appears there. Claude Opus 5.6, Opus 4.7, Opus 4.6, Opus 4.5 and Sonnet 4.6 are missing as well.